**Making Sources equal Uses**

Some parts of a leveraged buyout model have to match, and Sources and Uses is one such pair. The match typically comes from a single line item whose value is calculated as the difference needed to bring the two sides level. That balancing item is called the plug, and the first job is to work out which line it is. This guidance for Claude appears in the lbo-model skill, published by Anthropic in the model-builder agent plugin of its financial-services repository on GitHub.